# Code review: an inventory script for Managed Agents deployments

The change under review adds a shell command meant to show paused and archived deployments from the Claude API's Managed Agents beta.

```bash
curl 'https://api.anthropic.com/v1/deployments?status=paused&include_archived=true&limit=500' \
    -H 'anthropic-version: 2026-10-21' \
    -H 'anthropic-beta: managed-agents-2026-04-01' \
    -H "Authorization: Bearer $ANTHROPIC_API_KEY"
```

**Comment 1 (blocking): two parameters that cannot be combined.** `GET /v1/deployments` does not allow `status` and `include_archived` in one request. Keep one of them. The `status` parameter selects `active` or `paused`, and a request without it covers both. Archived deployments are reached only through `include_archived`.

**Comment 2 (blocking): `limit` is out of range.** The largest page size is 100, and 500 exceeds it. Dropping the parameter would give the default of 20 results per page, so set `limit=100` if large pages are the goal.

**Comment 3: pick the parameter that fits the purpose.** The inventory has to show archived entries. Because `include_archived` is false by default, removing it would hide them. Remove `status` instead, and pick out the paused deployments afterward from the `status` field on each returned object.

Suggested replacement:

```bash
curl 'https://api.anthropic.com/v1/deployments?include_archived=true&limit=100' \
    -H 'anthropic-version: 2026-10-21' \
    -H 'anthropic-beta: managed-agents-2026-04-01' \
    -H "Authorization: Bearer $ANTHROPIC_API_KEY"
```

**Comment 4 (minor).** If the requirement later shrinks to paused deployments with no archived ones, the query string becomes `?status=paused&limit=100`, and `include_archived` is left out.